The `/analyze-bond-basis` command of the LSEG Financial Analytics Plugin ends in a report with five parts: a future summary table, analytics for the cheapest-to-deliver (CTD) bond, a basis calculation table, historical context and a trade recommendation. The basis table shows gross and net basis and implied repo against market repo. The recommendation is long basis, short basis or neutral. Claude is told to lead with the basis trade assessment and the implied repo comparison, and to follow with the detailed analytics tables.